**What value does `CLAUDE_CODE_MAX_CONTEXT_TOKENS` take? A percentage? Characters?**

It takes the size of the context window, counted in tokens. For a model that accepts 500,000 tokens, the value is `500000`. When Claude Desktop runs through an LLM gateway, a session uses that number in place of the 200K tokens that it would assume for a model ID that it doesn't recognize. If several such IDs are in use on the device, enter the smallest window among the models behind them, since they all receive the same value. Set it in the `env` block of Claude Code managed settings on each device, and follow "Add a key to Claude Code managed settings", because new managed settings can replace Claude Desktop's policy, including the sandbox.